**A missing row in the configuration menu**

A teammate tells Wen, a mobile game programmer, that Claude Code has a menu switch for letting Claude ping her phone. She opens `/config`, scrolls through the list twice, and can't find anything like it.

The switch her teammate means is labeled **Push when Claude decides**. It is how the setting `agentPushNotifEnabled` appears in `/config`, and it allows Claude to send a push notification to her phone when it decides one is worth sending. Claude Code shows that row only when feature-flag fetching is on, so Wen should check whether feature-flag fetching is off in her setup.

In a settings file, the same option is a Boolean:

```json
{
  "agentPushNotifEnabled": true
}
```

Enabling it is only part of the job, because notifications also depend on completing the mobile push notification setup steps.